# Worked Example: One Zoom Refresh, Two New Tokens

Refresh token rotation means that Zoom replaces the refresh token each time it is used. The token-lifecycle guide of the partner-built Zoom plugin in anthropics/knowledge-work-plugins marks this as critical and illustrates it with sample values.

An app holds the expired access token `"abc123"` and the valid refresh token `"xyz789"`. It sends `xyz789` in a refresh request and gets back:

```
{
  "access_token": "def456",      // NEW access token
  "refresh_token": "uvw012",     // NEW refresh token
  "expires_in": 3600
}
```

The `expires_in` value is in seconds, so `def456` is good for one hour; the guide's middleware records the deadline in milliseconds as `now + (expires_in * 1000)`. The lifetime of `uvw012` varies, with about 90 days being common. The token `xyz789` is now invalid and must not be sent again.

Suppose the app writes only the access token:

```javascript
const response = await refreshToken(old_refresh_token);
const { access_token } = response.data;

await updateUserTokens(userId, { access_token });
```

The database still contains `xyz789`. When the app next tries to refresh, it sends that dead token and the request fails with error 4735, "Invalid refresh token". The guide calls this a common mistake.

The correct version writes both values:

```javascript
const response = await refreshToken(old_refresh_token);
const { access_token, refresh_token } = response.data;

await updateUserTokens(userId, {
  access_token,
  refresh_token
});
```

With this change the database holds `def456` and `uvw012`, and the following refresh sends `uvw012`.